**Q: Say our study gets shut down early. I believe the clinical-trial-protocol skill wants the participants themselves told, not just the regulators. Do I have that right?**

You do. On early termination, protocol Section 10.2 in Anthropic's clinical-trial-protocol skill has a letter explaining the termination sent to all enrolled participants. Several other parties are notified too. FDA is told for IND/IDE studies, within the timeframe the regulations require. The IRB (institutional review board) is notified immediately, with the reason for termination. Investigators at all sites are notified. Finally, the ClinicalTrials.gov record is updated so that the study status reads "Terminated", with the reason given.